Buffer's listing in the Claude Marketplace states that the tool works with all major social media networks and names twelve: Instagram, Facebook, LinkedIn, X, TikTok, YouTube, Pinterest, Threads, Bluesky, Mastodon, Google Business Profile and Substack. Buffer is used to plan, schedule and analyze posts, and its plugin lets Claude work across every channel in a connected Buffer account.